**A registry is one image short for an aquarium's water-log agent**

An aquarium's engineer wants an agent to read attached tank readings and return charts. Its self-hosted Claude Managed Agents sandboxes run on Kubernetes, where copying files for the Files API (in preview) takes an extra container in each sandbox pod, and the registry has no image for it yet.

That image is `cma-filesync`. The engineer sets `$REGISTRY`, `$TAG` and `$PLATFORM` as they were set for the other images, moves to the top directory of the archive for the release currently running, and builds and pushes it:

```bash
docker buildx build --platform "$PLATFORM" -f kubernetes/filesync/Dockerfile -t "$REGISTRY/cma-filesync:$TAG" --push .
```

The build recurs. At every upgrade it has to be run again from the new release's archive, because sandbox pods can't start without the image. Before copying is switched on, all sandbox images also need the release archive's scripts and `ant` version.